**Q: Deal multiples are just the equity purchase price over EBITDA, yes?**

No, the numerator is transaction value, which also adds assumed debt and subtracts cash acquired. The initiating-coverage skill's valuation reference, in Anthropic's anthropics/financial-services repository, says precedent transactions analysis uses the same multiples as trading comps but bases them on transaction value. The denominators are the target's Last Twelve Months (LTM) revenue, EBITDA or EBIT:

```
Transaction Value = Equity Purchase Price + Assumed Debt - Cash Acquired

EV/Revenue (LTM) = Transaction Value / Target's LTM Revenue
EV/EBITDA (LTM) = Transaction Value / Target's LTM EBITDA
EV/EBIT (LTM) = Transaction Value / Target's LTM EBIT
```